**Q: Last week Claude Tag posted a note about using our organization's default settings in a multi-workspace Slack channel. Its replies today have no such note. I assume it's picked up the channel's own settings now?**

It hasn't. Claude Tag posts the "This channel is open to more than one Slack workspace" notice about once a month in each such channel, not on every reply. A missing notice says nothing about which settings are in effect. As long as the channel is shared across workspaces in your Claude organization, every reply there runs under the organization's defaults, which are the access and settings on the **Slack** page, whether or not the notice accompanies it.